Every prototype that Tomás gets from Claude for his banking app uses the red button for ordinary actions, though his team reserves it for deleting things. He has been pasting the same reminder into each prompt.

The rule belongs in a usage note in his Claude design system, the reusable record of the brand's colors, type and components. A usage note tells Claude how to use a color, a type style or a component, and when not to. Claude reads a component's note before it builds with that component.

Tomás opens the design system's page and writes the rule in the red button's note, for example: "Use only for delete actions. Don't use it for saving or continuing." The same fix works when Claude keeps misusing one color. Design systems are in beta on Pro, Max, Ultra, Team and Enterprise plans.